**Exercise: label three tool results (async tools, Claude Messages API)**

Async tools let an application answer a slow custom tool call immediately and send more results for it afterward. The feature works on Claude Opus 4.8 and newer models without a beta header of its own. Every result can be sorted by two questions.

1. *When was it sent?* The first result is the one in the `user` message directly after the call. Any later result for the same call is a late result.
2. *Does it end the call?* A running result has `status: "running"` and keeps the call open. A final result is any other `tool_result` block, and it ends the call.

Suppose that a custom build tool was called with the ID `toolu_07`. The application sent block A in the message right after the call, and it sent B and C in later messages.

```json
{ "type": "tool_result", "tool_use_id": "toolu_07", "content": "Build queued.", "status": "running" }
{ "type": "tool_result", "tool_use_id": "toolu_07", "content": "Compiled 40 of 90 modules.", "status": "running" }
{ "type": "tool_result", "tool_use_id": "toolu_07", "content": "Build succeeded." }
```

Label A, B and C on both questions before reading on.

**Answers.** Block A is the first result, and it is running. Block B is late and running. That combination is called a progress update, and the build call is still open after it. Block C is late and final, because it carries no `status`, so the call ends there.

**Follow-up.** How would an ordinary result for a tool that returns in seconds be labeled? It sits in the message right after the call and has no `status`, which makes it both the first result and a final result.